**Q: We attached our customer-managed key a while back, so I've been telling my team that Access Transparency is on. Can I rely on that?**

Don't assume so. An organization that already has a customer-managed encryption key (CMEK) attached might still be without Access Transparency, the Anthropic feature that writes an `anthropic_access` activity to your Compliance API Activity Feed each time an Anthropic employee views your covered content.

Attaching a key can turn the feature on, but the presence of an existing key is not proof that it did. To learn your actual status, contact your Anthropic account representative, who can confirm whether Access Transparency is on for you.